Waiting at an airport gate, an event planner named Hannah remembers a job she meant to begin before leaving the office. She has only her phone in hand, and she would like the work to get going on her computer without waiting until she is back at her desk.

Pairing the Claude desktop app with the Claude mobile app covers this. Once the two apps are paired, she can share a task from her phone, and Claude can get started on it in Cowork on the desktop.

Two things are needed. The desktop and mobile apps have to be paired, since that link is what lets a task go from phone to desktop. Hannah also needs a plan that includes Claude Cowork, which is available on Pro, Max, Ultra, Team, and Enterprise.